**Which certificate authorities a runner trusts behind the Agent Proxy**

Once a Claude Code self-hosted runner points at the self-hosted Agent Proxy (public beta), the runner, its sessions, and the git commands in those sessions all have to trust the proxy's certificate authorities, even for requests to `api.anthropic.com`. Two authorities are involved, called the interception CA and the serving CA. Placing a TLS terminator in front of the proxy changes the second one: the authority that signed the terminator's certificate replaces the serving CA, while the interception CA is still required.